While wiring an automated grade-and-revise loop into a Python reporting service, a platform engineer needs to know whether the feature is in beta and where to declare that in his calls.

It is in beta. Outcomes in Claude Managed Agents, where a grader agent checks a writer agent's work against a rubric, relies on the `user.define_outcome` event and the `span.outcome_evaluation_*` events, all part of the Managed Agents beta. The Claude Cookbook Outcomes guide (May 3, 2026) defined the beta identifier once and passed `betas=BETAS` to both `client.beta.agents.create` and `client.beta.sessions.create` in the Anthropic Python SDK.

```python
import anthropic

BETAS = ["managed-agents-2026-04-01"]
client = anthropic.Anthropic()

# writer comes from client.beta.agents.create(..., betas=BETAS)
# env comes from client.beta.environments.create(...)
session = client.beta.sessions.create(
    agent={"type": "agent", "id": writer.id, "version": writer.version},
    environment_id=env.id,
    title="Brief: EV fast-charging unit economics",
    betas=BETAS,
)
```